Raj administers Windows laptops for a small software team. He wants Claude Code's file tools kept away from every `.env` file on those machines, and he isn't sure how to put a drive letter and backslashes into a rule.

He doesn't write them at all. On Windows, Claude Code normalizes paths to POSIX form before matching permission rules, so `C:\Users\alice` becomes `/c/Users/alice`. The drive letter turns into the first path segment, and an absolute pattern begins with two slashes. To match `.env` files anywhere on the C drive, the pattern is `//c/**/.env`:

```json
{ "permissions": { "deny": ["Read(//c/**/.env)"] } }
```

Some of Raj's developers keep code on a second drive. The pattern `//**/.env` matches across all drives:

```json
{ "permissions": { "deny": ["Read(//**/.env)"] } }
```